**Who switches on 30-day retention for the ineligible-customer workspace, and is there any data that must stay out of it?**

An organization admin turns on 30-day retention for the workspace serving end customers who aren't eligible for zero data retention (ZDR).

Protected health information (PHI) may have to stay out. Read your Business Associate Agreement (BAA): when it covers PHI only while you use ZDR, PHI must not go through a workspace with 30-day retention.

For PHI with a Claude model that requires 30-day retention, the route is a separate HIPAA-ready organization. Ask your Anthropic account team about one, and send no PHI until they confirm it's ready. These workspace steps apply on the Claude API, Claude Platform on AWS, and Claude Models on Google Cloud (Anthropic managed).